**Q: Is there a way for my MCP server to tell a client which scopes it needs when it rejects a request?**

Yes. Under the Model Context Protocol (MCP) specification, version 2026-07-28, a server can include a `scope` parameter in its `WWW-Authenticate` challenge, the HTTP header sent with a `401 Unauthorized` response. The parameter indicates the OAuth scopes required for accessing the resource. Including it is something servers can do, so a client shouldn't count on always finding it. The same header is also where a server may put `resource_metadata`, the URL of its Protected Resource Metadata. What the scopes mean and how clients should act on them is defined by MCP's Scope Selection Strategy.